**Q: I've built multi-step agents before, and joining records from different tools is usually the painful part. How does TreppMCP handle going from a property to its loan to the securitization?**

Every tool in TreppMCP, Trepp's connector on the Claude marketplace, shares a consistent schema and common identifiers. Those identifiers link property, loan and securitization data together. Trepp names two results of this design: multi-step workflows compose naturally, and results reconcile across domains. The shared schema applies to all of the tools, including `get_property`, `get_loans`, `get_deal` and `get_bonds`, and Trepp says that new tools plug into the same framework.